A score out of 100, shown beside the number of components reviewed and issues found, heads the report. Three tables sit below it: naming consistency (with a recommended standard to adopt), token coverage and component completeness. A list of three priority actions, led by the most impactful improvement, ends it. This is the output format for `/design-system audit`, the audit mode of the design-system skill in Anthropic's Design plugin.